Rafael builds decks and prices every job from the cost of lumber. He is tempted to ask an AI assistant what materials cost these days and plug the answer into his next bid.

Before doing that, he should run a knowledge cutoff check. A knowledge cutoff is one of the current limits of generative AI, and it means an assistant's information might be outdated. Rafael asks Claude or another AI assistant something time-sensitive or local: current pricing trends for a key material, a recent regulatory change in his industry, or a local licensing requirement. He then watches how it responds. It may caveat that its information could be outdated, it may guess, or it may present stale information as current. The last case is the dangerous one, since acting on stale figures presented as current could cost his business money.